# The business-pulse skill and its ledger connections

Anthropic's Small Business plugin, published in the GitHub repository anthropics/knowledge-work-plugins, includes a skill called business-pulse. Its report, the pulse, is divided into sections such as Cash & Finance, Revenue & Sales and Pipeline. A reference file, `data_sources.md`, maps each section to the MCP tool that produces it, an MCP tool being a call that a connected service makes available to Claude. The file opens with one rule for every section: dispatch all calls in a single parallel batch, and do not pull serially.

Cash & Finance draws on the ledger, meaning the business's accounting system. Whichever ledger is connected supplies the figures, and MYOB, NetSuite, QuickBooks, Xero and Zoho Books are treated as peers. Each amount carries the business's currency code, and thresholds are expressed in that same currency.

The mappings differ in length. For NetSuite, cash, receivables and profit-and-loss (P&L) metrics come from `ns_runReport` or `ns_runCustomSuiteQL`. QuickBooks has the longest mapping. The bank balance comes from `cash_flow_quickbooks_account`, shown with a delta against the prior week if one is available. Month-to-date revenue, current month against prior month, comes from `profit_loss_quickbooks_account`. The QuickBooks invoice list supplies outstanding receivables, accounts-receivable aging grouped by days since due (0–30, 31–60, 61+), and invoices more than 30 days past due, each named with customer, amount and days overdue.

A failed cash read has a fixed treatment. When it returns an error, an empty response or a "not connected" state, the skill tells Claude to mark the entire Cash section "n/a — ledger unavailable", say which ledger was unavailable, and continue. It is not to retry.